Capability-keyed, model-keyed, variant, legacy and successor are the five relationships that can hold between versions of an Anthropic-provided tool on the Claude API. Most such tools end their `type` with a `_YYYYMMDD` date, and a later date doesn't always make the earlier one obsolete. With capability-keyed versions, for example, old and new are both current. Anthropic releases a new version when behavior, schema or model support changes, and older versions remain available so that existing integrations continue to work.